**Skills and commands compared: tracking and wasted spend in Adspirer Marketing Analytics**

Two topics in Adspirer's Marketing Analytics plugin for Claude, conversion tracking and wasted spend, are each covered by both a skill and a slash command. The pairs overlap, but their descriptions differ.

| Topic | Skill | Command |
|---|---|---|
| Conversion tracking | `adspirer-analytics-conversion-tracking` | `/tracking-audit` |
| Wasted spend | `adspirer-analytics-competitor-research` | `/wasted-spend` |

**Conversion tracking.** The skill `adspirer-analytics-conversion-tracking` audits conversion tracking and assigns it a grade. Its reach includes Google, Meta, LinkedIn and other channels, along with GA4 (Google Analytics 4), Tag Manager and the Meta Pixel. The `/tracking-audit` command is a read-only audit that likewise grades tracking across your ad platforms, GA4, Tag Manager and the Meta Pixel. Its description adds a specific output: a list of the gaps to fix.

**Wasted spend.** The skill `adspirer-analytics-competitor-research` has two jobs. It finds wasted ad spend, and it researches the ads that competitors are running, using public ad libraries. The `/wasted-spend` command concentrates on the first job. It reviews, read-only, the spend that is not converting across your connected ad platforms, looking at things such as search terms, keywords, placements and audiences, and it proposes a fix for each item.

Competitor research appears only in the skill's description, and a proposed fix for every item is what the `/wasted-spend` command promises. Because both commands are read-only, their gaps and fixes are findings for the user to act on.